Removing a local Model Context Protocol (MCP) server from your client's configuration should come with a second action, which is rotating every secret the server held. You can also tighten the start of a server's run by not handing it a static token at all. Instead, have a secrets manager or broker issue a credential when the server launches, valid only for a short time. These launch-time, short-lived credentials, together with rotation on removal, are the advanced level of credential isolation for local MCP servers.